A podcast company turns episode transcripts into show notes and forecasts its spending with a home-made formula that converts characters to tokens. After moving from Claude Opus 4.6 to Claude Opus 5.6, the developer sees token counts above the forecast for transcripts of the usual length.

The tokenizer, which splits text into tokens, is the cause. Compared with Claude Opus 4.6, 4.5 and 4.1, the same text can take up to about 35 percent more tokens on Claude Opus 5.6. Numbers tuned on those older models can now be too tight.

Three things need headroom: `max_tokens` (`maxTokens` in the Java and PHP SDKs, `MaxTokens` in C# and Go), any triggers for compaction (the beta feature that writes conversation summaries), and cost estimates. The company should also check its client-side formula against token counting on Claude Platform, using real transcripts.